**Why an organization's plugin may run among personal plugins**

An organization's Claude Code plugin does not always run ahead of a person's plugins in the hook chain. According to the sec-default README, it sits among them, in the `user` tier, when a version list turns it on. The same holds for a git, GitHub or npm marketplace copy when managed settings don't declare that marketplace, or when the copy fails to prove against its install record and no list names it. Its tools then depend on one thing: the exemption in sec-default's `tool.register` hook for plugin ids that managed `enabledPlugins` turn on.